**Zero data retention and Covered Models on the Claude API**

Some organizations on the Claude API operate under zero data retention, abbreviated ZDR. That arrangement conflicts with a group of models that Anthropic calls Covered Models, of which Claude Fable 5.1 is one example. Covered Models require 30-day data retention. They aren't available under ZDR unless Anthropic has expressly authorized it for the organization, for example under Enterprise Frontier Safeguards. A ZDR organization without that authorization has to turn on data retention before it can use them.

The Claude Console resolves the conflict with a setting that turns on 30-day retention for an individual Workspace. Only organizations on the Claude API that use ZDR have this setting. An organization that already retains data for 30 days doesn't have it.

The unit of configuration is the Workspace. An organization that wants Claude Fable 5.1 in three Workspaces turns retention on three times, once in each. The effect is equally local: while retention is on for a Workspace, the organization's zero data retention stops applying to that Workspace, and the other Workspaces in the organization aren't affected. A single organization can therefore run one Workspace with 30-day retention for Covered Models while its remaining Workspaces stay on ZDR.

The setting also has a defined scope within the Workspace. It covers API requests and responses from that Workspace. Features that need to store data in order to work fall outside it, and these include the Batch API, the Files API, and Claude Managed Agents sessions.